**Q: I'm building an MCP client that connects to protected servers over HTTP. I keep seeing "Client ID Metadata Documents" mentioned. Do I need to support those?**

It is recommended. In the Model Context Protocol (MCP) authorization specification, version 2026-07-28, both MCP clients and authorization servers SHOULD support OAuth Client ID Metadata Documents, defined in draft-ietf-oauth-client-id-metadata-document-00. They are one of three ways an MCP client can obtain the client ID it must have before starting the authorization flow; the other two are pre-registration and Dynamic Client Registration. Client ID Metadata Documents carry a SHOULD, while Dynamic Client Registration (RFC 7591) carries only a MAY and is deprecated.